**Q: Ever since we connected a Google Cloud identity to Claude Tag, Go builds in the channel choke on big dependencies. What does Google Cloud have to do with Go modules?**

Go's default module proxy redirects to a signed URL on `storage.googleapis.com`. If your Google Cloud connection in Claude Tag's federated agent access covers that host, Agent Proxy adds the connection's token, and Google checks the identity's access instead of the URL's signature. As a result, Go can fail to download large modules (current behavior, may change). Set `GOPROXY` to your own module mirror in the environment variables for the channel, and allow the mirror's host. Choose a mirror that doesn't redirect to Cloud Storage.